**Q: Our Claude Desktop tool policy names `ProposeGoal`. Someone told me the tool was renamed and our entries are dead now. Do I need an emergency fix?**

The rename is real, but the entries kept working. In Claude Desktop v6.6395.0 (2026-11-17), the tool name `SetGoal` took the place of `ProposeGoal` in two managed configuration keys for built-in tools, `builtinToolPolicy` and `disabledBuiltinTools`. Entries that said `ProposeGoal` were still accepted in that release.

An existing policy or disabled-tool entry under the old name therefore needed no urgent change when devices updated to v6.6395.0. `SetGoal` is the name that release introduced for the tool in both keys.